# Decision guide: `entryId` or `apiKey` in the Zoom Contact Center SDK for Android

In the Zoom Contact Center SDK for Android, an object called `ZoomCCItem` defines a channel together with its identifiers. Two identifiers are in play, `entryId` and `apiKey`, and the right one depends on what is being built. The rules below come from the `contact-center/android` skill in the partner-built Zoom plugin, found in Anthropic's anthropics/knowledge-work-plugins repository, which lists them among its hard guardrails.

| Integration | How the SDK provides it | Identifier |
|---|---|---|
| Chat | `getZoomCCChatService()` | `entryId` |
| Video | `getZoomCCVideoService()` | `entryId` |
| ZVA | `getZoomCCZVAService()` | `entryId` |
| Scheduled callback | `getZoomCCScheduledCallbackService()` | `apiKey` |
| Campaign mode | Web campaign service and campaign metadata | `apiKey` |

**Is the integration chat, video or ZVA?** Use `entryId`. These three channels share the same identifier, although each one has a separate service getter.

**Is it a scheduled callback?** Use `apiKey`. Of the SDK's four channel services, scheduled callback is the only one paired with `apiKey`.

**Does the app run in campaign mode?** Use `apiKey` here too. The SDK's campaign support comes through a web campaign service and campaign metadata.

For example, an Android app that offers both a chat channel and a scheduled callback needs both identifiers: `entryId` for the chat channel and `apiKey` for the callback. In each case `ZoomCCItem` is what defines the channel and its identifiers.